**Q: Breaking changes are painful. Why did MCP accept them for Multi Round-Trip Requests instead of leaving elicitation alone?**

The argument in SEP-2322, the Model Context Protocol proposal created on 2026-02-03, is that the earlier approach was holding these features back. Adoption of server-initiated request features like Elicitation, Sampling and ListRoots was very low or blocked for many remote MCP servers and server-hosted clients. The cause it identifies is operational complexity, since supporting those features meant supporting SSE streams and server-side state. On that basis the proposal calls a breaking change necessary. It makes two: it replaces the way server-initiated requests are sent, and it reduces the set of client requests on which a server can send them.